**Optional fields of `BaseHookInput` (Python Agent SDK)**

`BaseHookInput`, the `TypedDict` of fields shared by all hook input types in the Python Agent SDK (`claude-agent-sdk`), marks three of its fields as `NotRequired`, so their keys can be missing. `permission_mode` is a `str` with the current permission mode. `prompt_id` is a `str` with the UUID of the user prompt being processed. `effort` has type `HookEffort` and reports the effort level when the hook runs.

```python
# Excerpt from BaseHookInput
permission_mode: NotRequired[str]
prompt_id: NotRequired[str]
effort: NotRequired[HookEffort]
```